Searching the package registry for a dedicated agents library turned up nothing for a developer at a car-wash subscription service. His app installed the Claude SDK months ago for Amazon Bedrock. A colleague's billing component is written in a language where the team uses no SDK at all.

No extra library is needed. The client for Claude Managed Agents on Amazon Bedrock (beta) is included in the same SDK packages that serve Claude in Amazon Bedrock. A new project installs the latest SDK version with the install commands given for Claude in Amazon Bedrock. Because his app already has the SDK, he upgrades it with his package manager.

The colleague can call the service without an SDK by working from the REST API reference, which AWS's guide to Claude Managed Agents links to.